# How to issue gateway keys and run a first Claude Code test

An LLM gateway sits between Claude Code and your model provider. Once it routes your Claude model names, follow these steps before distributing anything to developers.

**1. Create keys.** Issue a separate gateway key for each developer, which lets you attribute usage and offboard people individually. If developers will sign in with their company accounts, you need only one key, used for testing.

**2. Check a new key directly.** Substitute your gateway URL and the key:

```bash
curl -sS -w '\n%{http_code}\n' -X POST "https://llm-gateway.example.com/v1/messages" \
  -H "Authorization: Bearer <developer-key>" \
  -H "anthropic-version: 2023-06-01" \
  -H "content-type: application/json" \
  -d '{"model": "claude-sonnet-4-6", "max_tokens": 1, "messages": [{"role": "user", "content": "."}]}'
```

Status `200` with a `content` field shows that the key reaches the gateway and the gateway forwards the request. A `401`, when the same request already succeeded with your administrative or test key, means the developer key is wrong or not yet active at the gateway.

**3. Point Claude Code at the gateway.** Use the same configuration the rollout will deliver, but type it straight into a terminal instead of a `.env` or settings file. Closing the terminal then restores your machine's normal configuration.

```bash
export ANTHROPIC_BASE_URL=https://llm-gateway.example.com
export ANTHROPIC_AUTH_TOKEN="<developer-key>"
```

If the gateway reads the `x-api-key` header, export `ANTHROPIC_API_KEY` in place of `ANTHROPIC_AUTH_TOKEN`.

**4. Send a one-shot prompt.**

```bash
claude -p "Reply with one word: connected"
```

The test passes when a response comes back and the gateway log records a `POST` to `/v1/messages` with status `200`. Search the log by path rather than by full URL, because Claude Code adds a query string such as `?beta=true`.